**`create_agent` and what the orchestrator knows about workers**

`create_agent` is the delegation tool that the server gives an orchestrator agent in Claude Managed Agents (beta). It takes an agent name and a task string. The orchestrator can't see its workers' system prompts, so everything it believes about how they behave comes from its own system prompt. Keep that prompt's description of the workers in agreement with their actual prompts, because nothing on the server enforces the match. When the team has several worker types, name them explicitly in the orchestrator's prompt.